Marisol runs a small bakery and has Claude reorder flour from a wholesale website. Each time Claude needs to sign in, she confirms with her fingerprint, and she wonders what that step does beyond slowing her down.

She is using saved logins, a beta feature rolling out gradually on Claude's Pro, Max, and Ultra plans in the US, in its default mode, "Ask every time." All saved passwords are encrypted at rest with AES-256-GCM, each login with its own key that Anthropic holds. "Ask every time" adds a second lock: the password is also encrypted with AES-256-GCM under a key that her passkey unlocks and that Anthropic doesn't hold. A passkey is confirmed with a face, fingerprint, screen lock, or phone. The other mode, "Always allow," stores the password under a key Anthropic holds. In both modes, Anthropic can see the site and her username.